PayPal, as described in the PayPal connector listing in the Claude marketplace, is a global online payments system that supports online money transfers. The same description says it serves as an electronic alternative to traditional paper methods like checks and money orders. The connector itself is an MCP (Model Context Protocol) server that enables AI agents to interact with the PayPal platform.